`jobs.insert`, BigQuery's asynchronous job submission call, is idempotent only when the request supplies `jobReference.jobId`. A retry with the same ID then returns the existing job and creates no duplicate. The ID goes in the body:

```
{"configuration":{...},"jobReference":{"projectId","jobId","location"}}
```

The bigquery-api skill in anthropics/claude-tag-plugins states that `jobs.query` and the streaming insert `insertAll` are not idempotent, although `insertAll` supports a per-row `insertId` for best-effort deduplication.